**Q: How do I create a user profile in the Claude C# SDK and attach it to a request? Do I need the beta client?**

No beta client is needed. User profiles are a non-beta feature in Anthropic's C# SDK, so your requests stay on `client.Messages.*` with the types from `Anthropic.Models.Messages`.

Three calls manage the profiles themselves:

- `client.UserProfiles.Create(...)` creates a profile.
- `client.UserProfiles.Retrieve(id)` fetches one profile by its id.
- `client.UserProfiles.List()` lists profiles.

To connect a profile to a message request, take the profile id that comes back and set it as the `UserProfileID` property on `MessageCreateParams`. Watch the capitalization: the property name ends in `ID`, with both letters in uppercase.